**Which Anthropic API needs `mcp-tunnels-2026-06-22`**

Changes that can arrive with no deprecation period, and a beta header that has to be sent, are the terms of use for one of Anthropic's research-preview interfaces. The required header is this one:

```http
anthropic-beta: mcp-tunnels-2026-06-22
```

The interface that demands it is the Tunnels API, whose certificate endpoints sit under `/v1/tunnels/{tunnel_id}/certificates`. A developer building on those endpoints should include the header and expect that Anthropic may change the API while it remains in research preview.